**Invalid-token or provider errors on every Claude Tag sign-in to AWS**

When all of Claude's sign-ins to an IAM role fail with an invalid-token or provider error from AWS, check the provider URL. Using only the hostname, or any path other than `/agents`, produces that failure. The correct URL is `https://identity.anthropic.com/agents`, paired with the audience `sts.amazonaws.com`, and no thumbprint has to be supplied since AWS verifies the certificate itself. These settings belong to the IAM OpenID Connect (OIDC) identity provider that Claude Tag needs in the account owning the role.